**I'm tired of pasting chat replies into Word and reformatting them, and my team has often researched the same question before. Which connectors help with that in Claude Cowork?**

Two connectors address those problems for legal research memos. With the Microsoft 365 connector, the memo arrives as a Word document in your house format and is saved to SharePoint, so there is no chat reply to reformat. The iManage connector pulls prior memos on the same question from the matter workspace, which lets the answer build on what your team already knows. Add a separate connector for each tool; you control permissions and access.